"Why is it asking me this?" is the complaint Noor hears most from analysts using her team's Claude assistant. The approval pop-up shows a shell command and nothing else, so she started parsing commands herself to guess which file caused the request.

Two fields in the Python Agent SDK's `ToolPermissionContext`, the object handed to the `can_use_tool` permission callback, answer the question directly. `blocked_path` is the file path that triggered the permission request when one applies, for example when a Bash command tries to access a path outside the allowed directories. `decision_reason` is the reason the request was triggered, forwarded from a PreToolUse hook's `permissionDecisionReason` when the hook returned `"ask"`. Either field can be `None`, so she checks each before display.

```python
def explain(context):
    lines = []
    if context.blocked_path:
        lines.append(f"Path: {context.blocked_path}")
    if context.decision_reason:
        lines.append(f"Reason: {context.decision_reason}")
    return lines
```